**Quick one: could Anthropic's review role change or delete anything stored in `review-responses/`?**

It cannot. The review role's policy in the Amazon S3 Terraform setup file for a customer-held bucket with Enterprise Frontier Safeguards (EFS) on Claude Platform has no write or delete permission for that prefix. It gets `s3:GetObject` and `s3:ListBucket` on `review-responses/*`, the same read and list access that it has on `review-cases/*`.

Cases differ in being writable. `ReviewWritesCasesNamingTheKey` allows `s3:PutObject` on `review-cases/*` when the request uses SSE-KMS (`aws:kms`) with the bucket's key. The write, read and list statements all share one exception:

```hcl
StringNotEquals = { "aws:SourceIdentity" = "anthropic-efs-review-removal" }
```

They apply to any source identity other than the removal identity.